Seating four hundred wedding guests is handled by an optimizer that runs for six minutes, and an event-planning assistant on Claude Sonnet 5.5 exposes it as a custom tool. The developer wants the chat to carry on meanwhile and wonders what, precisely, turns the call into a background one.

Async tools on the Claude Messages API decide this by the first result: the `tool_result` block in the `user` message that directly follows Claude's call. If that block carries `status: "running"`, the call is an async call. The application therefore starts the optimizer and answers at once with that status instead of waiting for the seating chart.

From then on the call counts as running. It stops being so only when its final result, a `tool_result` block without that status, is in `messages`. A finished optimizer changes nothing until its outcome has been sent.